Claude keeps editing a generated file in Tomasz's TypeScript project, and his changes vanish on the next build. He wants Claude to learn, right after such an edit, where the real source lives.

A Claude Code `PostToolUse` hook, which runs after a tool call, can pass that note along in `additionalContext`. The field doesn't go at the top level of the JSON. It belongs inside the `hookSpecificOutput` object, next to `hookEventName`, which must be set to the event's name. His hook exits 0 and prints only this object to stdout:

```json
{
  "hookSpecificOutput": {
    "hookEventName": "PostToolUse",
    "additionalContext": "This file is generated. Edit src/schema.ts and run `bun generate` instead."
  }
}
```

For `PostToolUse`, Claude Code places the text next to the tool result, and Claude reads it on the next model request.